When the public internet cannot reach a cluster's issuer, as with `https://kubernetes.default.svc.cluster.local`, you hand Anthropic the keys yourself for Claude API Workload Identity Federation (WIF). Fetch them in the cluster:

```bash
kubectl get --raw /openid/v1/jwks
```

The output is wrapped as `{"keys": [...]}`. Drop that wrapper and place the array's contents in the federation issuer, next to `name` and `issuer_url`:

```json
"jwks": {
  "type": "inline",
  "keys": [{ "kty": "RSA", "kid": "...", "n": "...", "e": "AQAB" }]
}
```

This JWKS source is named `inline`.